**Briefing: the On-Call Kit and one of its test fixtures**

*What the kit is.* The On-Call Kit, published by Anthropic in the GitHub repository anthropics/oncall-kit, puts Claude in a team's incident channel. According to its README, Claude investigates when an alert fires and posts a first-pass diagnosis with a link behind every claim. A human decides what to do. Claude then watches the fix land and writes down what was learned.

*How it adapts to a team.* The kit's skills, which are markdown instruction files that each tell Claude how to do one job, name no specific vendor. They refer to capabilities such as the metrics source, the log store, the pager and the code host, and a generated file, `STACK.md`, maps each capability to the tool that the channel has connected. A guided setup drafts playbooks from the team's own incident history, including its alert threads.

*What INC-2020 is.* The repository also holds sample data, including `test-fixtures/corpus/threads/INC-2020.md`. This short markdown file imitates an incident thread. An alert bot announces that `mq-depth` is firing, and an invented engineer takes the alert. He looks at a metrics panel and the coordinator logs, checks the releases feed for a recent deploy, states a root cause, applies a fix ("split batches") and resolves the incident once metrics are back to baseline.

*How to read it.* The heading of INC-2020 marks it "FICTIONAL — test fixture". Its date of 2026-06-21, its engineer, its diagnosis and its fix record no real event at Anthropic or anywhere else.

*Status.* The README labels the kit a reference implementation, not maintained and not accepting contributions.